**A project's Files section in Claude**

The Files section of a Claude project is one of two places where files can be uploaded. What you add there stays available as a persistent reference across conversations. The other place is an individual chat, where a file is attached to that particular conversation. Both destinations accept uploads, and the Files section is the one meant for reference that persists from one conversation to the next.